**My teammate invited a few outside partners to our Claude artifact last week, and she's leaving the company on Friday. What happens to those invites?**

It comes down to whether each partner has accepted yet. When the person who sent an email invitation to a Claude artifact leaves your organization, their pending invitations stop working. The same happens if the sender stays but loses edit access to the artifact.

Partners who already accepted aren't affected. They keep access until someone removes them, so her departure alone won't shut them out. If you want an accepted partner gone, remove them in the artifact's Share menu. Email invitations are a beta feature.